**If I add the Concentriq LS plugin to Claude, it can only see the images my own account can see, right?**

That is correct, according to the plugin's listing in the Claude marketplace. The listing for Concentriq LS, a plugin that connects Claude to pathology images in Concentriq LS, states: "It respects your existing Concentriq permissions, and Claude only works with images you already have access to." The permissions a user already holds in Concentriq therefore set the limit on what Claude can work with through the plugin. An image that the user can already access in Concentriq is available for Claude to work with, and an image outside that user's access is not.